skills.sh, the registry of agent skills built by Vercel's Chief of Software, Andrew Qu, counts skills written by non-developers among its most popular entries, according to Qu. He explained the pattern in a Q&A with Anthropic: "Skills have opened up the door for non-technical people with a background in a specific field to contribute to the AI ecosystem."